**`--trust-plugin` and other ways the trust prompt is skipped**

`--trust-plugin` is a flag for `claude plugin eval` (Claude Code v2.1.269 or later) that skips the `Trust this plugin directory?` prompt. Use it only for a plugin you would run on your own machine. Claude Code also omits the prompt in two other situations: you trusted the directory earlier, either at that prompt or in an interactive `claude` session, or the target you pass is the name of an installed plugin or a skills-directory plugin.